**Q: Porting a hand-rolled HTTP client from Bedrock to Claude Platform on AWS. I've fixed the host, signing name and model ID. Any header I'm forgetting?**

Check for `anthropic-workspace-id`. Claude Platform on AWS requires this workspace header on inference requests and on resource requests.

It's easy to overlook because your existing code had no reason to send it. The header isn't applicable on either Amazon Bedrock integration, `bedrock-mantle` or `bedrock-runtime`, so migrating code has to add it whichever one it came from. That holds even for `bedrock-mantle` clients, whose Messages API request bodies carry over unchanged. For those clients, the workspace header joins the base URL, the SigV4 service name (`aws-external-anthropic`) and the model IDs on the list of required edits.